**Three kinds of work in Claude's file creation, compared**

When Anthropic announced on September 9, 2025 that Claude could create and edit Excel spreadsheets, documents, PowerPoint slide decks and PDFs in Claude.ai and the desktop app, it gave examples in three groups. All three end with ready-to-use files rather than only text responses or in-app artifacts. They differ in what the user provides.

| Kind of work | What the user provides | What Claude returns |
|---|---|---|
| Turning data into insights | Raw data | Polished outputs with cleaned data, statistical analysis, charts and written insights explaining what matters |
| Building spreadsheets | A description of what is needed | A spreadsheet with working formulas and multiple sheets |
| Cross-format work | Material in one form | The information presented in another format |

For spreadsheet building, Anthropic listed three examples: financial models with scenario analysis, project trackers with automated dashboards, and budget templates with variance calculations.

For cross-format work, each of Anthropic's examples pairs an input with an output. An uploaded PDF report becomes PowerPoint slides. Shared meeting notes become a formatted document. Uploaded invoices become organized spreadsheets with calculations.

Spreadsheets therefore appear in two of the groups. A user who describes a budget template is asking Claude to build one from a description, while a user who uploads invoices is asking Claude to organize existing material into one.